**Producing output schemas from an Actor's code**

Three files, `dataset_schema.json`, `output_schema.json` and `key_value_store_schema.json`, are the output schemas that can be generated for an Actor, which is a serverless cloud program on Apify. When they need to be created or updated, the Apify plugin from the Claude marketplace has a skill that derives them from an analysis of the Actor's source code. Its name is `apify-generate-output-schema`.